# How to split a large Claude Code skill into supporting files

A skill in Claude Code is a directory with a required `SKILL.md` file of instructions. When that file has accumulated API specifications and long example collections, all of that text loads into context each time the skill runs. Splitting the material into supporting files fixes this.

**1. Check the length.** The recommended size for `SKILL.md` is under 500 lines. Detailed reference material belongs in separate files.

**2. Move the detail into files in the skill's directory.** Leave the overview and navigation in `SKILL.md`, and give each kind of detail its own file:

```text
my-skill/
├── SKILL.md (required - overview and navigation)
├── reference.md (detailed API docs - loaded when needed)
├── examples.md (usage examples - loaded when needed)
└── scripts/
    └── helper.py (utility script - executed, not loaded)
```

Only `SKILL.md` is required. The other files here are examples of what a skill can carry.

**3. Link each file from `SKILL.md`.** Claude needs to know what a supporting file contains and when to load it, so pair each link with a short statement of its purpose:

```markdown
## Additional resources

- For complete API details, see [reference.md](reference.md)
- For usage examples, see [examples.md](examples.md)
```

After the split, invoking the skill brings in the short `SKILL.md`. Claude loads `reference.md` when a task calls for API details and `examples.md` when it calls for usage examples, and tasks that need neither leave both files out of context.